**Q: I'm new to setting up @Claude for my team, and I keep seeing "identity profile". What is that, and why would I make one?**

An identity profile is a named, reusable bundle of policy for @Claude, the agent that responds when you tag `@Claude` in a connected chat surface and that is backed by remote Claude Code sessions. That definition comes from the `config-guide` skill of the `claude-tag-troubleshoot` plugin, in the GitHub repository anthropics/claude-tag-plugins.

The reason to make one is reuse. Profiles exist so that one policy bundle can be defined once and then reused across many places. A set of network rules, credentials and repository permissions that several channels need can live in a single named profile.